**Q: Anthropic's BDR webinar covers setup too, not just demos, correct?**

Correct. "Claude for Business Development Representatives", Anthropic's on-demand webinar for BDRs (business development representatives), includes a getting-started part on setting up Claude Cowork with the connectors and skills that business development workflows need. It also builds two workflows live. The first is automatic reply drafting for an inbox, with drafts in the rep's tone and format that are ready for sign-off. The second is an overnight account sweep that runs across every account and pulls warm signals, including hiring intent and funding news.